**`allowedChannelPlugins`**

`allowedChannelPlugins` is a Claude Code managed setting for administrators that concerns plugins able to push channel messages. Claude Code has a default list of plugins allowed to do so, and this key replaces that list with the one the organization supplies. It has one prerequisite, which is `channelsEnabled: true`.